**IPv6 address in the Claude Code sandbox allowlist: what's the syntax?**

Wrap the IPv6 literal in square brackets, and add a port after the closing bracket if you want one. In `sandbox.network.allowedDomains`, the setting that pre-allows hosts for sandboxed commands, `"[::1]"` allows every port on that address, and `"[::1]:443"` allows only port 443.

```json
{
  "sandbox": {
    "network": {
      "allowedDomains": ["[::1]:443"]
    }
  }
}
```

Leaving the port off matches every service at the address, so include it when you need just one. Entries in `sandbox.network.deniedDomains`, the list that blocks hosts, take the same bracketed IPv6 form with the same optional port.